**My understanding is that the redline from the commercial-legal plugin's vendor review is just suggested wording pasted as plain text. Correct?**

No, the redline document is a .docx file with tracked changes. When the user asks for one, the `vendor-agreement-review` skill in Anthropic's commercial-legal plugin tells Claude to output that file using the docx skill. Each change carries a comment citing the playbook position, which is the team's own stance on that contract term as recorded in its practice profile. The document is produced only on request, since the default output of the review is the full memo.